Where does the work begin when a solar-panel installer wants field engineers to reach its quoting agents with company logins? The developer assumed that it began on the server, then got stuck on what to type for the token's intended recipient.

For a self-hosted Claude Managed Agents server, OpenID Connect (OIDC) sign-in begins in the identity provider. Register the server there as an API, give it an identifier such as `api://cma-server`, and have clients request tokens for that API.

The identifier then goes into the server's settings file, in the issuer entry under `auth.issuers` that describes the provider:

```yaml
audiences: [api://cma-server]
```

`audiences` lists the values that a token's `aud` claim can carry, so the identifier chosen during registration is the value that the developer was missing. Restart the servers after adding the entry.